`artifact_badges_enabled` is the Claude Compliance API update type for the Achievements setting, which shows members achievements and rankings for the artifacts shared across the organization. `artifact_personalized_recommendations_enabled` is the update type for the setting that recommends artifacts shared across the organization to each member. Both occur in the `updates` array of `ClaudeOrganizationSettingsUpdated` activities from `GET /v1/compliance/activities`, with optional, nullable boolean values.